**Do scheduled Slack tasks get handled differently from typed ones?**

A task that fires on a schedule and a message that a teammate types in a Slack channel receive identical treatment from Claude Tag: there is one path for channel requests. Each of them runs in isolation, and the place where it runs is kept free of the credentials your admins provisioned. That isolated place is the Claude Tag sandbox, the compute environment in which Claude does a channel session's work.